**Caching a coding agent's tools**

How many tool-specific caching exceptions does a coding agent on the Claude API have to learn if it carries only a shell tool and an editing tool? None. Those two tools, bash and the text editor, count as standard client tools, and neither brings prompt caching considerations of its own. The developer marks the last entry in the `tools` array with `cache_control` in the usual way, which caches every definition from the first tool through the marked one, and keeps those definitions unmodified between requests.